A machine learning engineer plans to test an order-handling agent on thirty old cases that a colleague picked out, and to book the security team once the build is finished. Two items in the readiness checkpoint of Anthropic's forward deployed engineering (FDE) playbook point a different way. In "How Anthropic's engineers turn ideas into AI agents" (December 7, 2026), "data access" means read access to live production data, ideally with a way to snapshot it. That lets the team build evals from snapshots of live systems rather than hand-picked historical cases, and reach production shadow mode, where the agent runs alongside the people doing the work today, sooner. "Security and compliance" means the review path is identified and started early enough to run in parallel with the build, rather than at go-live.